**Default** is a Claude Code cloud environment whose network access is set to **Limited**, with the **Allow package managers** option checked. Sessions that run in it can reach the default allowlist, which covers package registries, cloud provider APIs, container registries, and common development domains. A cloud environment's allowlist is what filters outbound traffic through a cloud session's network.